# Image, Artifact or Memo: Choosing How to Share a Gift Pyramid from the Claude App

A gift pyramid drawn inline by Claude in the Claude app breaks a fundraising goal into tiers. Every tier lists its gift range, how many gifts are needed there, and how many qualified prospects that realistically takes, while a slider above lets you drag the goal so that all tiers rebuild. Once the shape is useful, there are three ways to take it to other people.

| Audience and setting | Format | How to get it |
|---|---|---|
| A board or campaign committee viewing a deck | Image | Hover over the pyramid and use the options to copy it as an image |
| Stakeholders in a live feasibility conversation | Artifact | Ask Claude to turn the pyramid into an artifact |
| A consultant or board chair who will read | Feasibility memo | Ask Claude to write the memo version |

**Pick the image** when slides are the medium and one goal amount is under discussion.

**Pick the artifact** when the goal itself is open for debate. An artifact here is the version of the pyramid you bring into the meeting and operate live: you drag the goal, and the room watches the prospect requirements move with it.

**Pick the memo** when the reader needs the argument in prose. Claude converts each tier's gap, the shortfall between the prospects required and the prospects in the pipeline, into a paragraph you can hand over.

A development director who faces a committee meeting and then a call with a consultant could copy the image for the first and request the memo for the second.